**Where does `claudecode.evals.run_eval` put its results and its cloned repos, and can I change either location?**

Both locations have defaults and both can be changed. The `claudecode.evals.run_eval` command, which runs the SAST (Static Application Security Testing) Evaluation Tool in Anthropic's anthropics/claude-code-security-review repository, accepts these options:

- `--output-dir PATH` sets the directory for results. The default is `./eval_results`.
- `--work-dir PATH` sets the directory where git repositories are cloned and stored. The default is `~/code/audit`.
- `--verbose` enables verbose logging so that you can see detailed progress.

Without either path option, evaluation results go to `./eval_results` and the cloned repositories are stored under `~/code/audit`.